`Mcp-Name` is an HTTP header defined by SEP-2243 for the Model Context Protocol (MCP) Streamable HTTP transport. Under SEP-2663, the Tasks Extension proposal (created 2026-04-27, status Final), a client that sends `tasks/get`, `tasks/update`, or `tasks/cancel` over Streamable HTTP MUST set `Mcp-Name` to the value of `params.taskId`. The companion header `Mcp-Method` carries the JSON-RPC method name. A poll for one task therefore uses these values:

```
Mcp-Method: tasks/get
Mcp-Name: 786512e2-9e0d-44bd-8f29-789f320fe840
```

SEP-2663 is a historical record of the accepted design, and the current MCP specification holds the authoritative requirements.